**A 403 saying "Access restricted by network policy" from Claude for Government**

When a direct API call to Claude for Government comes back with HTTP 403 and the message `Access restricted by network policy. Contact your IT administrator.`, the network's tenant allowlist is the cause. The agency's proxy added an `Anthropic-Allowed-Tenant-Ids` header naming the tenants that may be reached from that network, and the caller authenticated as a tenant outside that list. The error code on this response is `tenant_restriction_violation`.